The head of a subscription business is preparing a board slide on how many customers she expects to lose, and her draft gives the figure to two decimal places. It looks rigorous, but she wonders whether it claims too much. The statistical-analysis skill in Anthropic's data plugin covers this under the heading "Anchoring on Specific Numbers", where it warns against false precision, meaning a figure stated more exactly than the evidence supports. Its illustrative example is the forecast "Churn will be 4.73% next quarter", which, the skill says, implies more certainty than is warranted. Churn is the share of customers who leave. The 4.73% is an illustration and not a real forecast. The alternatives that the skill gives are to state a range or to round the number appropriately.